Priya runs the platform team at a logistics company. She drafted a policy for a new warehouse-software team but left its group list blank, planning to fill it in once the identity team named the group. After the redeploy, the server that signs her developers into Claude Code would not come up.

That server is the Claude apps gateway, configured by one file, `gateway.yaml`. At boot it inspects the `match` block of every managed policy, which decides who the policy applies to, along with the `admin_groups` list. It stops, with an error naming the field, when it finds an empty `groups` list, an empty entry in `groups` or `admin_groups`, or an empty `email_domain`.

Priya reads the field name in the error and fills in the real group before starting the gateway again:

```yaml
managed:
  policies:
    - match: { groups: [warehouse-devs] }
      cli:
        permissions: { deny: ["WebFetch"] }
```